A report that prints `cancel_by: 2026-11-01`, a Sunday, with no weekday and no warning gives a silently wrong effective deadline. That example comes from renewal-tracker, a skill in the commercial-legal plugin of Anthropic's claude-for-legal repository, which calls weekend dates the single most common cause of missed renewal deadlines. Its remedy is to fix the date when the entry is ingested, recording the last business day on which notice is effective, not later when the window has already moved.